# Questions and answers: custom tools in the TypeScript Claude Agent SDK

**What does a minimal custom tool look like?**
A custom tool is your own function, made callable by Claude. This one is defined with `tool()` and then placed in a server:

```typescript
import { tool, createSdkMcpServer } from "@anthropic-ai/claude-agent-sdk";
import { z } from "zod";

const getTemperature = tool(
  "get_temperature",
  "Get the current temperature at a location",
  {
    latitude: z.number().describe("Latitude coordinate"),
    longitude: z.number().describe("Longitude coordinate")
  },
  async (args) => ({ content: [{ type: "text", text: "..." }] })
);

const weatherServer = createSdkMcpServer({
  name: "weather",
  version: "1.0.0",
  tools: [getTemperature]
});
```

**What is the last argument to `tool()`?**
It is the handler, an async function invoked whenever Claude calls the tool, with validated arguments as its input.

**What must the handler return?**
An object with a `content` array is mandatory. You may also include `structuredContent` and `isError`, but neither is required.

**Is `content` limited to text?**
No. A block's `type` can be `"text"`, `"image"`, `"audio"`, `"resource"` or `"resource_link"`. A tool that returns a picture or a file uses `image` or `resource` blocks.

**Can I make Claude's calls to one tool wait for approval?**
Yes, in the TypeScript SDK. `createSdkMcpServer()` returns a config object, held in `weatherServer` above. Add a `permission_policy` for the tool to that object, either to require approval for Claude's calls or to block them.

**What if my application grows to a large number of tools?**
Use tool search. It loads tools on demand and is the way to scale an Agent SDK application to many tools.